An investment-research boutique has kept its internal earnings-call summarizer in the same workspace for a long time, under a Legacy Zero Data Retention (ZDR) arrangement. The developer wants to upgrade that workspace to the new safeguards in place.

In the Claude Console, the **Enterprise Frontier Safeguards** card can't be selected for an existing workspace on **Legacy ZDR**. Enterprise Frontier Safeguards, in beta on Claude Platform on AWS, needs a new workspace here. The developer adds the bucket and confirms it passes **Test setup**. On https://platform.claude.com/settings/workspaces, she then creates a workspace, selects the card, and chooses the bucket under both storage settings. If the card or the bucket can't be selected, or the Claude Console doesn't finish creating the workspace, the next step is to contact the Anthropic account team.